**Questions and answers on reading Sentry events**

These answers draw on the Sentry REST API reference in the `sentry-api` skill of Anthropic's claude-tag-plugins repository. `{org}` and `{project}` are slugs, and `{event_id}` is a 32-hex-character ID.

*Two paths end in `events/`. How do they differ?*
`GET /api/0/projects/{org}/{project}/events/` is one project's raw event stream, with the parameter `full=true`. `GET /api/0/organizations/{org}/events/` is the cross-project query behind the UI's "Discover" / "Explore" feature, where the caller chooses columns.

*How are those columns chosen?*
The `field` parameter is repeated once per column, for example `title`, `count()` and `p95(transaction.duration)`. The other parameters are `query`, `sort`, `per_page`, `statsPeriod` or `start`/`end`, `project`, `environment` and `dataset`.

*Is `transactions` a current dataset?*
It is legacy, as is `discover`. The other `dataset` values are `errors`, `logs`, `profile_functions`, `spans`, `tracemetrics` and `uptime_results`.

*Where is the whole payload of one event?*
`GET /api/0/projects/{org}/{project}/events/{event_id}/` returns it, including `tags`, `contexts`, `sdk` and `entries[]`, which covers the exception, breadcrumbs, request and threads.

*What is inside the exception entry?*
Each item in `entries[]` is a typed section. The one with `"type": "exception"` holds `data.values[]`, and every value has `type`, `value`, `module` and `stacktrace.frames`. A frame carries `filename`, `function`, `lineNo`, `colNo`, `context`, `vars` and `inApp`.

*Which frame is the crash site?*
The last one, `frames[-1]`, because the list is ordered from the outermost frame to the innermost.